An IT administrator, Fatima, is moving a university lab's computers onto the Claude apps gateway. Several machines still carry someone's earlier claude.ai login or an old API key, and she wants Claude Code sessions to go through the gateway regardless.

Two managed settings now behave this way. Claude Code 2.1.261 came first: machines whose managed settings pin `forceLoginMethod: "gateway"` ignore a leftover API key or claude.ai login and ask for `/login`. Bedrock, Vertex AI and Foundry sessions were unaffected by that change.

Claude Code 2.1.265 then covered machines with `forceLoginGatewayUrl` in managed settings. They are Claude apps gateway sessions from startup, like those with `forceLoginMethod: "gateway"`, and a leftover claude.ai login or API key is not used. With either setting in place, the old credentials on Fatima's lab machines are left unused.